Shot lists went missing from a wedding photographer's planning assistant. The cause was a move operation in the developer's code: `draft.txt` was given the name `shots.txt`, and the earlier `shots.txt` was silently replaced.

The assistant pairs `claude-opus-5-6` with the Claude API memory tool, whose `rename` command moves `old_path` to `new_path` through the application's handler. A handler should never overwrite an existing destination on `rename`. It should leave both files in place and return `Error: The destination {new_path} already exists`:

```json
{
  "type": "tool_result",
  "tool_use_id": "toolu_01C4D5E6F7G8H9I0J1K2L3M4",
  "content": "Error: The destination /memories/shots.txt already exists",
  "is_error": true
}
```

A second check belongs beside it. When the file or directory being moved isn't there, the recommended message is `Error: The path {old_path} does not exist`.